A shipping-quote assistant built on the Claude API is prompted to give a price and explain how it was reached. Its scoring script extracts the number and ignores everything else, so a prompt variant that drops the explanation scores just as well as one that supplies it.

This is drift between the prompt and the grader, the function that turns an output into a score. A grader must reward what the prompt actually asks for; otherwise it penalises models that follow instructions. Another common form is a prompt that says "at least X" paired with a grader that passes only strictly more than X. The developer should read the prompt and the grader side by side, confirm that each request is scored as written, and add a check for the explanation.